The error "Assessment not found - Please complete Subskill 1 first." is what Claude is told to show, before exiting, when a prerequisite check fails at the start of the decision stage in Anthropic's Prior Authorization Review Skill. The check confirms that the consolidated assessment from Subskill 1 exists, contains a recommendation field and includes clinical data. That assessment is read from a JSON file:

```python
with open('waypoints/assessment.json', 'r') as f:
    assessment = json.load(f)
```

Nothing else is required, and no tools are listed, because this stage is document generation only. It is Subskill 2, Decision & Notification.